`/close-month` is the Claude for Small Business workflow for closing the books at month end. Claude reconciles the books against every place money moves: sales settlements, card spend, and payroll. It flags mismatches down to the transaction, writes a plain-English P&L (profit and loss statement), and creates a close packet for the accountant. An owner can request it in plain words, for example "close September".